Four tickets sit on the board of a podcast production team whose assistant uses the Claude API. Each describes a different kind of token waste, and Claude Platform has one approach aimed at each.

- The assistant starts every session with dozens of tool schemas it rarely uses. Tool search reduces tool definitions loaded upfront.
- Publishing an episode takes a chain of back-and-forth tool calls. Programmatic tool calling, where Claude writes one script for the chain, reduces `tool_result` roundtrips.
- The same unchanging definitions are billed on request after request. Prompt caching reduces the token cost of repeated tool definitions, though the token count in context stays the same.
- Long editing sessions carry outputs from early steps that nobody needs. Context editing reduces old `tool_result` blocks in the history.

Because each approach reduces something different, the team can use them together.